# Code review: a Python status line script for Claude Code

The script below reads the session JSON that Claude Code sends to a status line command on stdin and prints one row for the bar.

```python
import json, sys
d = json.load(sys.stdin)
full = " CONTEXT FULL" if d["exceeds_200k_tokens"] else ""
print(f'{d["session_name"]} | {d["effort"]["level"]} | billed ${d["cost"]["total_cost_usd"]:.2f}{full}')
```

**`session_name` may be missing.** The field holds the custom name from `--name` or `/rename`, or otherwise the AI-generated session title. With neither, it is absent, and a default display name like `my-app-3f` does not fill it.

**`effort.level` may be missing too.** It is absent when the current model doesn't support the effort parameter. When present, it is the session's level (`low`, `medium`, `high`, `xhigh` or `max`), not one set by a skill, a subagent or `ultrathink`. An unsupported setting shows as the level Claude Code ran instead, a changed level appears even before it starts, and a level in `CLAUDE_CODE_EFFORT_LEVEL` is the one displayed.

**"billed" is the wrong label.** `cost.total_cost_usd` is a client-side estimate at list price unless a `modelPricing` table applies, and it may differ from the bill. It returns to $0 when `/clear` starts a new session.

**"CONTEXT FULL" misreads the flag.** `exceeds_200k_tokens` compares the latest API response's combined input, cache and output tokens with a fixed 200k threshold, regardless of the real window size.

```python
import json, sys
d = json.load(sys.stdin)
name = d.get("session_name", "unnamed")
effort = d.get("effort", {}).get("level", "-")
big = " >200k" if d["exceeds_200k_tokens"] else ""
print(f'{name} | {effort} | est. ${d["cost"]["total_cost_usd"]:.2f}{big}')
```